Not every team that builds with Claude on Amazon Bedrock wants to look after IAM roles, account-level permissions and AWS credentials, and this is common in corporate environments. Bedrock offers such teams another way to authenticate: a bearer token used instead of AWS credentials. With an Anthropic SDK, the token can be handed to the client in code. It can also be left in the environment, where the SDK finds it while resolving credentials under the name `AWS_BEARER_TOKEN_BEDROCK`.